In risk detection for self-hosted Claude Managed Agents, the yardstick for a session is the agent's own configuration. Claude Haiku 5.5 compares what the agent did in the transcript with that setup, such as its MCP servers, allowed tools, and instructions. Examples of acts it flags are deleting data without asking, getting around a denial, and using a credential that the agent wasn't given.